**Tried printing `block.text()` from a Claude Managed Agents message in Java and didn't get a plain string. How do I reach the actual words?**

You are one level short. An agent-message event holds a set of content blocks, returned by `event.asAgentMessage().content()`. On each block, `text()` is optional, so you have to unwrap it before reading. `ifPresent` hands you the text block when there is one, and calling `text()` on that block gives you the words to print:

```java
if (event.isAgentMessage()) {
    event.asAgentMessage().content().forEach(block ->
        block.text().ifPresent(textBlock -> System.out.print(textBlock.text())));
}
```

Blocks with no text are skipped by `ifPresent`. Place this check inside the loop over the session's event stream, where `event` is the current item.